**Q: We rolled a plugin out to sales. The Claude Enterprise dashboard gives org-wide totals, but how do I see which people actually ran it?**

Use the Claude Enterprise Analytics API and add this parameter to a request to its plugins endpoint:

```
group_by[]=user_id
```

The org-wide total becomes one row per user per plugin, showing which team members actually invoked it. The skills and connectors endpoints accept the same parameter, so you can also see who runs a given skill or connector and how often.

These three endpoints can group by RBAC (role-based access control) group or product surface too, and they can filter to a single skill, plugin or connector by name, which isolates the plugin you distributed.